**Review notes: C# support assistant using `BetaRefusalFallbackHandler`**

The pull request adds the Claude C# SDK's beta handler that retries refused messages on fallback models. All calls stream. The single fallback entry is:

```json
{"model": "claude-opus-5", "thinking": {"type": "adaptive"}}
```

**1. The entry's `thinking` has no effect here.** On streaming retries, C# reads only `model` and `speed` from an entry, as do TypeScript, Java, and Ruby. Python, Go, and PHP apply the whole entry. Put `thinking` on the request if the retry needs it.

**2. The state is created per request.** The PR calls `BetaFallbackState.Create()` inside the send method. A state holds the position of the entry that took over, and only requests that share it start there. Create one for each conversation, or for a wider scope whose requests should move together, and reuse it:

```csharp
var state = BetaFallbackState.Create(); // once per conversation

using (state.Use())
{
    // each beta Create a Message call for this conversation
}
```

**3. The custom filter on handover turns is redundant.** A `fallback` block marks where one model handed over to another. In a history turn that has one, the C# handler (like Go and Java) already removes the following from before the last `fallback` block: thinking blocks, `connector_text`, every `tool_use`, and each `server_tool_use` with no result.

**4. The filter also deletes thinking from ordinary turns.** That isn't needed. The handler passes those thinking blocks through unchanged, and the API discards any that the fallback model can't read. Remove the filter.